**Batches of 3-10 tracked changes**

Three to ten related changes make up one batch when Claude adds tracked changes to a Word document, a size chosen to keep debugging manageable without losing efficiency. A batch gets tested before work moves on. The edits are first planned in markdown and only then written into the file's OOXML, and every one of them must be implemented systematically for the tracked changes to be complete. Anthropic's docx skill in claude-agent-sdk-demos calls this process the redlining workflow.